Suppose an engineer has been testing the Claude API on a laptop with an exported key and now wants to see the alternatives before settling on one:

```bash
export ANTHROPIC_API_KEY="sk-ant-..."
```

That key is one of four methods that Claude Platform sets against each other. The other three are signing in with the `ant` command-line tool, Workload Identity Federation and App Attest. One interaction matters when the engineer switches: while `ANTHROPIC_API_KEY` remains set, the SDK and the CLI do not automatically use the credentials from a CLI sign-in. The comparison of all four methods is in the Claude Platform Authentication documentation.